Tool use in the Claude API lets Claude emit a structured request that the application's code, or Anthropic's servers, then runs. It fits tasks that require something the model can't do from text alone. Four kinds of task qualify: actions with side effects, fetching fresh or external data, producing structured outputs with a guaranteed shape, and calling into existing systems such as databases, internal APIs and filesystems.